**My Managed Agents session called my custom tool and then just sat there. Is it broken?**

Most likely it is waiting for you. In Claude Managed Agents (beta), Claude never executes a custom tool, meaning a tool that you defined yourself. The call runs in three steps:

1. Claude emits a structured request for the tool.
2. Your code carries out the operation.
3. You send the result back to the session.

Custom tool calls are among the tool calls that pause the session, so your application has to receive each one and answer it. Once the result arrives, Claude uses it to continue the task. Check that your application is picking up these calls and returning results for them.